Leave the default encryption key of a Google Cloud Storage bucket alone once the setup file has assigned it. For customer-owned storage under Enterprise Frontier Safeguards, which is in beta, each attachment to a workspace makes Anthropic confirm that the bucket still has the default key it had when you activated it. If someone has changed it, the Admin API rejects the attach with status 400. The response reports `storage_verification_failed` in `error.details.error_code` and lists an `encryption` check under `error.details.failed_checks`.